Reading the model out of a `fallback_message` entry is the first step in keeping a conversation on a fallback model. The entry is found in the response's `usage.iterations` after a server-side fallback on the Claude Messages API. A message thread (beta, header `message-threads-2026-08-12`), the feature that stores a conversation server-side, keeps one model, so the existing thread can't switch. Open a new thread with `"thread": {"type": "create"}`, put the model from that entry in `model`, and leave the `fallbacks` field off the request.